The Standalone tag in Claude's Settings > Design systems marks a design system that still lives in standalone Claude Design (claude.ai/design) and has not been migrated. Such a design system is missing from the + menu, and Claude can't use it in conversations. If there seems to be no place to start the migration, a colleague may have run it already, and Settings > Design systems shows what came over. Design systems may also be off for the organization, in which case an owner turns them on under Organization settings > Artifacts. The feature is in beta on Pro, Max, Ultra, Team and Enterprise plans.